Claude Sonnet 5 and Claude Haiku 5.5 share their three biggest differences from Claude Sonnet 5.6 for Messages API code. Thinking can't be disabled, forced tool use (a tool choice of `any` or `tool`) returns errors, and so do edits to earlier turns. Cost separates the two paths: input and output prices equal those of Claude Sonnet 5, while the price per token exceeds that of Claude Haiku 5.5. Code from Claude Sonnet 5 also sees default effort fall from `high` to `medium`.